`"Tool execution was interrupted before completion. Please retry."` is the text that Claude Managed Agents (beta) uses to close out tool calls cut short by an interrupt. It arrives as an error tool result, one for each pending call, when a `user.interrupt` targets a child thread blocked on `requires_action` in a multiagent session. A child thread is the separate event stream of a subagent. Threads of a dynamic workflow run are handled by separate interrupt rules.